**Immediate and Gradual Disabling of Webhook Endpoints in Claude Managed Agents**

Anthropic stops delivering Managed Agents webhooks to an endpoint under three conditions, a behavior called auto-disable. In every case the endpoint's `disabled_reason` records the cause. Two of the conditions act instantly, and one depends on elapsed time.

The instant pair consists of a `3xx` response and an address problem. The address check happens at connect time: should the endpoint's URL resolve to a non-public IP when a delivery is made, the endpoint is disabled then, with `auto-disabled: endpoint URL resolved to an invalid address`. A DNS change that points a working hostname at a private address would therefore disable the endpoint on the next connection.

The gradual condition is continuous failure over a sustained period, reported as `auto-disabled after sustained delivery failures`. What is measured is how long the failures have lasted, not how many deliveries failed. One `2xx` response resets the window. An endpoint that keeps failing on a single troublesome event while accepting others is consequently not disabled by that event.

When studying a run of failures in your own logs, the two available times mean different things. The `webhook-timestamp` header is re-stamped for each attempt, which keeps retries inside the five-minute freshness check in the SDK's `client.beta.webhooks.unwrap()`, and it tells you when that attempt was made. The `created_at` field in the payload tells you when the event itself occurred.

All three conditions are reversible from the Console. Reversal affects future events only: anything emitted during the disabled period is not replayed afterward.